Wealth.com's plugin for Claude supports three requests that its marketplace listing spells out for financial advisors. An advisor can ask Claude to walk through a client's estate snapshot. The advisor can also have Claude flag planning risks and gaps, or draft an executive summary that can be brought straight into a client meeting.